**Required versus optional fields on the web fetch tool**

*Building a config wrapper for Messages API tools. For web fetch, which keys must exist, which are extras, and do any depend on the version?*

A definition starts with a `type`, such as `web_fetch_20250910`, and `"name": "web_fetch"`. The optional parameters are `max_uses`, `allowed_domains`, `blocked_domains`, `url_sources`, `citations` and `max_content_tokens`. Your wrapper should not send `blocked_domains` together with `allowed_domains`, because they cannot be combined.

Two further optional parameters depend on the version: `use_cache` requires `web_fetch_20260309` or later, and `response_inclusion` requires `web_fetch_20260318` or later.

```json
{
  "type": "web_fetch_20250910",
  "name": "web_fetch",
  "max_uses": 10,
  "citations": { "enabled": true },
  "max_content_tokens": 100000
}
```

Claude Managed Agents differs: web fetch is on by default in the agent toolset, without `max_uses`, `citations` or `cache_control`.